**How do I keep old Claude Code builds from running when they might not honor our managed settings?**

Set a version floor with the managed setting `requiredMinimumVersion`:

```json
{
  "requiredMinimumVersion": "2.1.309"
}
```

Claude Code refuses to start on any version below that number. The floor keeps out older builds that lack some managed settings or enforce them less completely.

There is one limit to plan around. The key itself arrived in a build from early June 2026, and it works only on that build and later ones, so it has no effect on a copy of Claude Code older than that. The floor also leaves newer versions free to start, and capping them takes a separate key, `requiredMaximumVersion`.